Before switching on BigQuery access, an IT architect named Tomás is drawing a data-flow diagram for his team. His company runs Claude Desktop on third-party inference, and he has penciled in an arrow from Google through Anthropic's servers to the laptop. He wants to know whether that arrow is right.

It isn't. When Claude Desktop on third-party inference uses Google's remote MCP servers, such as the BigQuery server, the device talks to Google directly. Each user's Google tokens remain on the device, and no Google data travels through Anthropic's infrastructure.

Tomás does need a different arrow. Anything Claude reads from Google, such as rows returned by a query, becomes part of the conversation, and the conversation is sent to the organization's inference provider. His diagram should show device to Google for the data access, and device to inference provider for the conversation.